# next_page and page in Get Chat Project Usage

`next_page` is the opaque pagination cursor in a response from the Claude API's Get Chat Project Usage endpoint. Passing its string as the `page` query parameter of the next request returns the following page:

```bash
curl -G https://api.anthropic.com/v1/organizations/analytics/apps/chat/projects \
    --data-urlencode "page=$NEXT_PAGE" \
    -H 'anthropic-version: 2026-10-21' \
    -H "Authorization: Bearer $ANTHROPIC_API_KEY"
```

Here `NEXT_PAGE` holds the cursor from the previous response. A null `next_page` means no more results exist. The endpoint requires a Claude Enterprise plan and a key with the `read:analytics` scope.